**Which Anthropic course to take first, and what follows**

A student deciding where to begin is pointed to Anthropic API fundamentals. The Prompt engineering interactive tutorial comes second, followed by Real world prompting in third place. Prompt evaluations is fourth, and Tool use is the fifth and last. This sequence is the one Anthropic suggests in the README of anthropics/courses, the GitHub repository that holds its five educational courses.